**What `pause_turn` asks the caller to do**

`pause_turn` is a stop reason that the Claude Messages API might return while an Agent Skill (a folder of instructions, scripts and resources that runs through the code execution tool) is busy with long-running work. It means the API paused the operation, since some Skill operations need several requests. To let Claude continue its turn, pass the response back as-is in a new request. That request must also carry the container ID from the paused response, or it runs in a new container and the files from earlier in the turn are lost.